A student opens VS Code in a university lab and Claude will not start. A message appears at the top of the panel, and his usual response has been to close the editor and reopen it.

That message is the error banner for a failed start in the Claude Code extension for VS Code. Claude Code 2.1.336, released on December 3, 2026, made it more useful in three ways. The Try again button appears after more kinds of failure, so he can often retry in place. When the cause is a missing program or wrapper, the error text names the fix, which he can apply or pass to lab staff. Keyboard focus also returns to the message box. With 2.1.336 or later, reading the banner and pressing Try again is the first step.